Yolanda, a sole in-house lawyer at a manufacturer, needs to know how courts currently treat a clause and hopes her internal briefing tool can settle it. It cannot. Topic briefs from the `/brief` skill, in the legal plugin of Anthropic's anthropics/knowledge-work-plugins repository, synthesize what is available in connected sources, and they do not substitute for formal legal research.

The skill gives Claude two instructions that follow from this limit. Claude is always to note the limitations of the sources searched. When a topic requires current legal authority or case law, Claude is to recommend that the user consult a legal research platform (Westlaw, Lexis, etc.) or outside counsel. Yolanda can use `/brief topic [query]` to learn what her company has written about the clause, and turn to one of those routes for the case law.